The `theme` setting in Claude Code accepts seven built-in string values for the interface colors:

- `"auto"` matches the light or dark background of your terminal.
- `"dark"` and `"light"` are the dark and light themes.
- `"dark-daltonized"` and `"light-daltonized"` are the dark and light themes with colorblind-friendly colors.
- `"dark-ansi"` and `"light-ansi"` are the dark and light themes limited to your terminal's ANSI color palette.

```json
{
  "theme": "dark-ansi"
}
```